The founder of a regional accounting practice has a plan to open a second office. Before presenting it to her partners, she wants to hear the objections a finance chief or a strategy lead would raise, but her firm has neither role.

One technology executive has described a way to get that outside view. According to Anthropic's July 8, 2026 article on Thomson Reuters, the company's CTO, Joel Hron, turns to Claude Cowork in his own work to take on the perspective of a CFO or strategy officer and pressure-test ideas. An idea is examined from the viewpoint of a role other than his own. This fits Hron's broader observation in the article that AI is making people "more T-shaped," able to reach across product, design and finance. Product, operations and business teams at Thomson Reuters also use Claude Cowork, for process automation and light prototyping.